The `cold-start-interview` skill of the privacy-legal plugin (Anthropic's claude-for-legal repository) treats small and large firms differently. For a solo or small-firm practice with no hierarchy, Claude skips the internal escalation chain, fills the escalation table's "escalate to" column with outside counsel or "no further escalation," and, for DPA (data processing agreement) negotiation, replaces "escalate to GC" (general counsel) with "consult outside counsel" where applicable. For a midsize or large firm, Claude asks about the approval chain, billing thresholds, and who signs off above the user.